**Q: If a site adapts on its own, can a team preview Netomi's behavior before launch, or is it a matter of turning it on and hoping?**

A preview exists. Netomi's Experience Simulator lets teams watch how ADX, its Agentic Digital Experience product, responds to synthetic customers who have different histories, goals and circumstances. According to Netomi President Justin Wexler, teams refine their objectives and policies before deployment and afterward measure the live experience against them. He says this lets a team direct the outcomes it cares about without having to script every possible customer journey.